Sofia, a mobile developer, worries about leaving Claude Code on a task over lunch. She suspects that two of the acceptance criteria in her design doc contradict each other, and she pictures Claude chasing an unreachable finish line until she comes back to shut it off.

Claude Code's `/goal` command has a verdict for this case. After each turn, an evaluator model checks the completion condition she set. If it judges that the condition can never be satisfied, it returns "impossible". Claude Code then clears the goal and records a failed entry in the transcript along with the reason.

Sofia doesn't need to run `/goal clear` herself. When she returns, she can read the reason in the failed entry, revise the condition, and set a new one with `/goal <condition>`.